**Looking for a key that was saved last month**

Oleg, a data platform administrator, added a warehouse connector so Claude could run queries from Slack. Now he wants to reread the key he entered, and he considers asking Claude in a channel to print it from its working environment.

Neither route works in Claude Tag. Connector credentials are kept in a credential store, and once saved, a credential is never displayed again. They also aren't placed in the session sandbox, the isolated environment built for each thread where Claude runs code.

The credential is added by Agent Proxy, the network boundary between the sandbox and everything else. When Claude's request to the warehouse crosses it, Agent Proxy retrieves the matching credential only at the moment of injection and attaches it to the request at the boundary, outside the sandbox. The query is authenticated without the key sitting where Claude works.